A lab data steward keeps a project folder for every public dataset his group reuses. He would like a file describing each study to sit in that folder, so that nobody has to copy text out of a terminal.

The `sra_geo_fetch.py` script in the nextflow-development skill of Anthropic's bio-research plugin can write that file. Its `info` subcommand gets metadata about an NCBI GEO study before downloading, and adding `-o` with a file name saves the information to JSON:

```bash
python scripts/sra_geo_fetch.py info GSE110004 -o study_info.json
```

Here GSE110004 is the GEO study ID and `study_info.json` is the file that gets written. The `info` subcommand reports the study title and summary, the organism with a suggested genome, sample and run counts, data types, estimated download size and a suggested nf-core pipeline. For another study, he would swap in that study's ID.